Catching console.log only in TypeScript files takes two conditions in Anthropic's hookify plugin, shown below: a path matching `\.tsx?$` and new text matching `console\.log\(`. The same pairing of path and text detects an API key being added to a .env file, by regex-matching `file_path` to `\.env$` and checking that `new_text` contains `API_KEY`. The writing-hookify-rules skill names that rule, whose message says to ensure the file is in .gitignore, `warn-env-file-edits`.

```markdown
---
event: file
conditions:
  - field: file_path
    operator: regex_match
    pattern: \.tsx?$
  - field: new_text
    operator: regex_match
    pattern: console\.log\(
---

Console.log in TypeScript file!
```